**Create federation rule, inline**

**Create federation rule** lets you make a new federation rule while creating an MCP tunnel in the Claude Console, without leaving the create flow. It comes with the **Federation rule** picker, which is revealed once **Set up programmatic access** is turned on. The picker's other use is selecting a rule that already exists. Either way, the rule must have the `workspace:manage_tunnels` scope. MCP tunnels are in research preview on Claude Platform, and federation rules belong to Workload Identity Federation.